Before answering an agent from Claude Managed Agents with an access token, settle ten questions. Is `iss` a stored customer issuer? Does the signature verify under `kid` and `alg`? Are `typ` and `aud` right? Is now between `nbf` and `exp`? May the customer use this `resource`? Is `aud_tenant` valid, if you use it? Does the customer's policy allow this caller? Are the scopes allowed? Is the `jti` new? Counting `typ` and `aud` separately, these are the required checks on a workload authorization grant (beta, by request).